Seven months into an annual Claude Enterprise term, an engineering director wins approval to hire eight developers. He assumes that they must wait for the renewal date to get Claude, or that the company would pay a full year for each late arrival.

Neither assumption holds. Seats can be added to a Claude Enterprise plan at any time during the annual term. New seats are prorated, meaning the charge covers only the remainder of the billing cycle, and that charge is made immediately.

The director should tell finance to expect the cost at the time of purchase. He should also choose the number carefully if the plan is self-serve, since seats on self-serve Enterprise plans can't be removed during the term and reductions take effect only at renewal.